**There are two OAuth requests in flight when people sign up with Claude from my connector. How do I match the callback to the original?**

Use one fresh random value as the key for everything. In this beta flow, Claude's request goes to your authorization server, and your sign-in request goes to `auth.claude.com`. Link them like this:

1. Validate Claude's request, then save it in the browser session under a new random value.
2. Send that value as the `state` of your sign-in request.
3. Store your `nonce` and code verifier under it.
4. When the person returns, look up Claude's request with the `state` that comes back.

Also carry the value in the pages you render, so that a person with two open tabs doesn't get the flows mixed.